**Four out of five match. Ship the rubric?** The owner of our Claude app went through the pilot grades for the new eval and disagreed with just one.

Not yet. The grading method is ready only when the grader's scores line up with the app owner's judgment, and a single pilot case they would have scored differently means the rubric needs more work. Find out what lies behind the disagreement: something they care about that isn't measured, or something penalized that they don't mind. Revise the rubric, then show them a fresh batch of graded cases. Repeat until their judgment and the grader's agree, and finish by getting an explicit yes on the final version.